A logistics company's platform engineer runs a script that gives Claude access to each new carrier's tracking service by storing a secret for it. After months of onboarding carriers into the same place, the latest run fails with status `400` and this message:

```text
the bundle holds as many credentials as it can
```

The script calls the Claude Tag API, a beta for Claude Enterprise organizations only, and its requests send `anthropic-beta: experimental-claude-tag-2026-10-21`. The error code in `error.details.error_code` is `credential_limit_exceeded`. It means that the Bundle, the Claude Tag resource that holds these credentials, has reached its credential limit.

Two fixes work. The engineer can delete a credential from the Bundle, such as one for a carrier the company dropped, and then add the new one. Alternatively, the new credential can go into another Bundle. Deleting a credential can't be undone.